**Expertise that an agent picks up when the task calls for it**

A general-purpose agent on Claude Managed Agents (beta) can be given a domain's workflows, its context and its best practices in a form that can be reused. The material is filesystem-based, and the agent draws on it automatically whenever it is relevant to the current task. The result is an agent that works as a specialist in that domain. These packages of domain-specific expertise are known as skills.